**Timeline: HumanLayer from first prototype to CodeLayer**

These dates come from Anthropic's November 17, 2025 profile of HumanLayer, a Y Combinator (YC) startup, and its interview with Dexter Horthy.

**August 2024.** Horthy built a minimum viable product (MVP): an agent that coordinated with people in Slack and handled basic database cleanup, such as dropping any table that had gone unqueried for 90+ days. Basic human approval steps were wired in because the team did not want an AI application running raw SQL unsupervised. Demos to startups across San Francisco brought his first paying customers.

**YC F24 batch.** That progress got HumanLayer into the accelerator. The team committed fully to an API and SDK through which AI agents reach humans for feedback, input and approvals over Slack, email, SMS and other channels.

**Through Q1 2025.** Customer discovery covered dozens of engineering teams building AI agents. "Every team had rolled their own agent architecture," Horthy said. A better API would not be enough, the company concluded; it also had to help establish patterns and principles so the ecosystem could mature.

**April 2025.** Horthy published "12-Factor Agents: Patterns of reliable LLM applications." The guide, which went viral, drew together the team's experience with production agent systems and highlighted best practices for context engineering, then an emerging discipline.

**Q4 2025.** HumanLayer's product CodeLayer helps teams run multiple Claude agent sessions in parallel using worktrees and remote cloud workers. Between the start of the quarter and the article's publication, the company had closed several large pilots with engineering teams of all sizes.